Ingrid maintains a Java library-catalog system and wants to try Claude for book summaries on her laptop. Before writing anything, she wants to know whether her installed tools are recent enough and where the first file belongs.

The Claude API quickstart for Java has two prerequisites: a JDK (Java Development Kit) at version 25 or later, and one build tool, either Gradle or Maven, on the `PATH`. With those ready, a single line creates the project and its Java source directory:

```bash
mkdir -p claude-quickstart/src/main/java && cd claude-quickstart
```

She adds a build file that depends on the Anthropic Java SDK, `com.anthropic:anthropic-java`. Her program is saved as `QuickStart.java` in the source directory, usually `src/main/java/`. Gradle users run it with `gradle run`, and Maven users run it with:

```bash
mvn compile exec:java -Dexec.mainClass=QuickStart
```